**`seen_event_ids`: the Set in a Ruby Managed Agents reconnect**

`seen_event_ids` is an example name for a `Set` of event IDs that keeps a reconnecting client from handling an event twice. For a Claude Managed Agents (beta) session, open the stream first so it buffers, fill the set from `events.list` with `auto_paging_each`, then tail live events. Known IDs are skipped and new ones are added.

```ruby
require "set"

stream = client.beta.sessions.events.stream_events(session.id)

seen_event_ids = Set.new
client.beta.sessions.events.list(session.id).auto_paging_each { |past| seen_event_ids << past.id }

stream.each do |event|
  next if seen_event_ids.include?(event.id)
  seen_event_ids << event.id
  puts "#{event.type}: #{event.id}"
end
```